**Finding the settings of a tunnel proxy someone else deployed**

An engineer inheriting a running tunnel should first learn how it was installed. If Helm was used, the settings sit in a rendered ConfigMap, and their origin is `gateway.config.*`. If Compose was used, they are in a YAML file at `/etc/mcp-gateway/config.yaml`. Those two locations are where the proxy of MCP tunnels on Claude Platform (research preview) reads its configuration.